Three situations justify a pause by Claude Fable 5 during long-running work: an action that is destructive or irreversible, a real change of scope, and a need for input that nobody but the user can supply. On reaching one, the model should ask its question and end the turn, without closing on a promise. Writing these three categories into a brief checkpoint instruction is enough, and no exhaustive list of cases is required.